Every line on each investor's statement has checked out, yet a fund's finance chief still has questions. Do the balances carry forward properly, do they add up to the whole fund, and are the pledged amounts right?

The nav-tieout skill, part of the statement-auditor plugin in Anthropic's anthropics/financial-services repository, has Claude run three additional checks beyond the line-by-line comparison of an LP (limited partner) statement. First, ending capital on this statement should equal beginning capital on next period's draft, a check that applies only if the draft is available. Second, the sum of all LP ending capitals should equal the fund's NAV (net asset value), within rounding. Third, the commitment, unfunded and recallable figures should agree to the commitment register. These test the statement against the following period, the fund total and the register in turn.